**Q: What's the default maximum runtime for an MCP tool call in Claude Code, and can I set one limit for everything?**

With nothing configured, the limit on a call is about 28 hours. To apply your own limit across all MCP servers, set the `MCP_TOOL_TIMEOUT` environment variable in milliseconds. This example allows one hour:

```bash
MCP_TOOL_TIMEOUT=3600000 claude
```

A server with its own `timeout` field in its configuration entry uses that value instead, because the field overrides `MCP_TOOL_TIMEOUT`. A call can also fail sooner than either limit if it goes silent, since Claude Code has a separate idle limit for calls that send no response or progress.